# Worked example: preparing a release in a Claude Code cloud session

Priya starts a Claude Code cloud session in an Anthropic-hosted environment and asks Claude to fix a bug, push the fix, tag the release, update a Projects v2 board and upload the build to AWS.

**The push succeeds.** Git inside the session's VM presents a scoped credential. The GitHub proxy, which handles the session's GitHub operations, verifies it and swaps in Priya's actual GitHub token. API requests from the built-in GitHub tools also go out with her real credentials substituted, as do those from `gh` under the `proxy-injected` placeholder.

**The tag is rejected.** The proxy refuses pushes of anything other than a branch, and it would refuse a branch deletion too. Priya also notes what it doesn't do: it places no limit on which branches a push can update. To guard `main`, she configures branch protection rules on GitHub, where rulesets would also serve.

**The board update isn't possible.** Projects v2 exists only in GitHub's GraphQL API, which the proxy rejects with a 403. Priya considers setting a personal `GH_TOKEN`, but the restriction applies to all requests through the proxy no matter whose credentials they carry, so the result would be the same 403.

**The upload lacks real credentials.** Claude finds that `AWS_ACCESS_KEY_ID` has the value `proxy-injected`. The session set this as a placeholder, which can also appear in Google Cloud variables. For real AWS credentials, Priya adds network secrets to the environment.